An identity engineer at a logistics company has a puzzling ticket. A dispatcher using the Claude Office add-in in Outlook for Mac sees `Tag: 9n156`, which means the host's auth broker can't complete. The engineer has already confirmed that the company's Entra app is registered in the correct cloud.

That rules out the usual cause. The Entra app guide of the claude-for-msft-365-install plugin says this error is almost always a sovereign-cloud account reaching an app registered in the commercial cloud. When the app is already in the right cloud, the guide points to Conditional Access as the next place to look.

The setting to look for is the deprecated *Require approved client app* grant. It blocks nested app authentication (NAA), the broker-based sign-in used by desktop Office and Outlook web. The engineer checks the Conditional Access policies for that grant.